**Claude GitHub App status under Settings › Connectors › GitHub**

Claude GitHub App status was added for cloud sessions in Claude Code 2.1.282 on September 24, 2026. It appeared at Settings › Connectors › GitHub and showed whether the Claude GitHub App was installed and reachable for the user's account. The same place offered steps to connect, install or reconnect.